Which threads send `session.thread_terminated` in Claude Managed Agents webhooks (beta)? An advisor thread terminates once its consultation completes, and the threads of a workflow run terminate when the server archives them, by the end of the run. A subagent that finishes its work goes `idle` and is not terminated. The primary thread never sends this event, and its end, including archival of the whole session, appears only as `session.status_terminated`.